An engineering manager is tired of company coding events whose demos never ship, and she looks for a format that ends with real work in production. League, a healthcare company that adopted Claude company-wide, ran such an event in March and named it the Accelatron. Anthropic's Claude Enterprise case study describes it as a 48-hour company event. Dan Galperin, League's CTO and co-founder, said: "It was not a hackathon. The brief was: go into your backlogs, take real problems, and see if you can get from the backlog to production in 48 hours." Teams shipped real fixes and features that week, and the event set the expectation that this speed was League's new normal.